An esports commentary tool's tokens all name `esports-claude` as their intended recipient, so its developer tried to grant Claude API access on that basis alone. Anthropic rejected the configuration.

In Workload Identity Federation, a rule's `match` block decides which identity-provider JWTs are exchanged for Anthropic access tokens. The `audience` matcher is not allowed by itself: at least one of `subject_prefix`, `claims` or `condition` must be set as well. The restriction guards against rules that would accept every token from an issuer. Adding the workload's subject fixes it:

```json
{
  "match": {
    "audience": "esports-claude",
    "subject_prefix": "svc:commentary"
  }
}
```

The audience check passes when the JWT's `aud` claim contains that exact string. If `aud` is an array, such as `["stats-api", "esports-claude"]`, one exactly matching element is enough.